Model IDs such as `claude-opus-4-8` put a hyphen where the friendly name has a dot. On the Claude API, Opus 4.8 is `claude-opus-4-8`, Sonnet 4.6 is `claude-sonnet-4-6`, Haiku 4.5 is `claude-haiku-4-5`, and Fable 5.1 is `claude-fable-5-1`. The pattern helps with reading IDs, but it is no basis for inventing them. Use only exact IDs from the model catalog, since an incorrect ID causes an API error. The Python SDK shows the pairing of ID and name:

```python
m = client.models.retrieve("claude-opus-4-8")
m.id            # "claude-opus-4-8"
m.display_name  # "Claude Opus 4.8"
```